**Q: I'm adapting the cold-deal check from business-pulse. The HubSpot property for last activity is `hs_last_activity_date`, isn't it?**

It isn't. The business-pulse skill in Anthropic's Small Business plugin notes that HubSpot has no `hs_last_activity_date` property and no `hs_lastactivitydate` property either. The property behind HubSpot's "Last Activity Date" on deals is `notes_last_updated`.

To find deals gone cold, the skill calls `search_crm_objects` and filters for deals that are in an open stage and whose `notes_last_updated` value is more than 7 days ago. Both conditions apply, so a closed deal with old activity is not counted. The results appear in the Pipeline section of the pulse report.